Working with a reference genome outside the usual builds, a bioinformatician watches her run stop at the step that recalibrates base quality scores.

That step is BQSR, base quality recalibration. The Bio-Research plugin's troubleshooting notes for nf-core/sarek give two pieces of advice when it fails. The first is to check that known sites are available for the genome in use. The second is that, for non-standard references, the step can be skipped:

```bash
--skip_bqsr
```

The `--skip_bqsr` parameter defaults to false, meaning recalibration is not skipped unless the flag is added. Because her reference is non-standard, she fits the case the advice describes: she checks the known sites first and, if they are unavailable, adds `--skip_bqsr` to her nf-core/sarek command.